"Set quiet hours and breaks" is a link that appears on Claude's monthly recap, found at Settings > Reflect, in the older Settings layout. It is another place where break reminders and quiet hours show up, in addition to Settings > Time and focus in that layout. These optional time controls are in beta on the Free, Pro, Max, and Ultra plans and work independently of the recap.